In the middle of grading, a teacher named Lucía dismissed a dialog in Claude Desktop by clicking **Not now**. A few minutes later she asked Claude to update her lesson plans and found that the cloud session wasn't using the folder she had renamed that morning.

The dialog was the question that Claude Desktop, on macOS 14 or later, asks when a connected folder has been renamed or moved: whether to keep it connected at its new location. **Not now** means that this session won't use the folder until she connects it again.

She has two ways forward. The direct one is to connect the folder to the session again from its new location. She can also restart Claude Desktop, because the app can ask the question again after a restart, and then she can click **Keep connected**.